A mobile developer hits a strange error in a framework that changes every few weeks. The fix depends on the exact version she is running, and she wants her coding assistant to check what is published now.

Anthropic's May 7, 2025 announcement of web search on the Anthropic API said web search was also available in Claude Code, adding the latest information from the web to development workflows. With web search enabled, Claude Code can access current API documentation, technical articles, and other information on development tools and libraries.

Anthropic called this particularly valuable in three cases: working with new or rapidly evolving frameworks, troubleshooting obscure errors, and implementing features that require version-specific API references. Her problem touches all three, and the condition is that web search is enabled.